**Client compaction versus API compaction**

A long-running agent on Claude Fable 5.1 is filling its context and has to shed some. If the application compacts the history itself, the next request differs from the conversation recorded in later `thinking` blocks, and that reasoning is dropped or the request fails. If the Claude API's own threshold compaction or context editing does the work, nothing registers as an edit. The difference comes from preserved thinking, which evaluates the transcript as submitted by the client on models that have the check.